A marine biologist's repository holds application code and a folder of cell-by-cell analysis files in which Claude summarizes dive logs. She asked for the whole directory to be moved to 1.x of the `anthropic` Python SDK, and the analysis files still install an old release.

Notebooks inside the agreed scope are part of the upgrade. An `.ipynb` file is JSON, so the inventory searches match inside the cell sources just as they do in ordinary modules. The edits go into those source strings, and `%pip install` lines are updated along with the code.

The JSON must stay valid. Quotes inside a source string need escaping, as in this updated install line:

```json
"%pip install \"anthropic>=1,<2\""
```

She classifies notebook matches like any others, editing SDK uses and leaving unrelated names such as a water `temperature` column.